**Timeline: using employment-legal as a company grows into new places**

This sequence follows one possible order of use for the Employment Counsel Plugin (`employment-legal`), found in Anthropic's anthropics/claude-for-legal repository.

**Stage one: first run.** The team runs `/employment-legal:cold-start-interview`. It asks for the states and countries where the company has employees, reads the handbook plus three recent termination memos, and produces a jurisdiction-aware escalation table. The configuration goes to `~/.claude/plugins/config/claude-for-legal/employment-legal/CLAUDE.md`, where plugin updates leave it intact.

**Stage two: routine work.** Questions on wages, hours or general employment matters go to `/employment-legal:wage-hour-qa [question]`, which answers with jurisdiction in mind. New policies come from `/employment-legal:policy-drafting [topic]`, which adds state supplements where they are needed. When someone proposes handbook edits, the handbook-updates skill diffs them against the current handbook and flags the effect on state supplements.

**Stage three: a new country.** Planning starts with the kickoff skill:

```
/employment-legal:expansion-kickoff [country]
```

Outside counsel matters at this point. The plugin's README lists outside counsel as a prerequisite and states: "No country-specific or jurisdiction-specific legal advice is produced without outside counsel engagement on any close call or new jurisdiction."

**Stage four: expansion in progress.** As the project moves, the team updates its tracker:

```
/employment-legal:expansion-update [country]
```

The detailed frameworks and templates are kept in reference skills, which the per-mode skills load as needed. The plugin has two of them: `international-expansion` for this work and `internal-investigation` for investigations.